**Code review: a script that updates member roles**

A teammate submitted a shell helper that calls the Claude API's Update User endpoint, part of the beta organization reference, to change a member's organization role.

```bash
curl https://api.anthropic.com/v1/organizations/users/$USER_ID \
    -H 'Content-Type: application/json' \
    -H 'anthropic-version: 2026-10-21' \
    -H "Authorization: Bearer $ANTHROPIC_API_KEY" \
    -d '{
          "role": "user"
        }'
```

**Request.** The URL is right: the operation is a `POST` to `/v1/organizations/users/{user_id}` on `https://api.anthropic.com`, and `$USER_ID` supplies the User's ID. The body sets `role` to `user`, and the headers send JSON content type and a bearer token.

**Version header.** The author asked whether `anthropic-version` must be present. It is an optional string header. Sending `2026-10-21`, as the script does, matches the reference example.

**Handling success.** The script currently ignores the output. A 200 response is a `BetaOrganizationUser` object with `id` (such as `user_01WxYzAbCdEfGhJkMnPqRsTu`), `added_at`, `email`, `name`, `role` and `type`, where `type` is `"user"`. Printing `id` and `role` from it would show which member was touched and what role the API reports.

**Handling failure.** There is no error branch yet. The endpoint's listed error is `sandbox_egress_restricted`, returned with HTTP status 403 and found at `error.details.error_code` in the body. The Claude API's general HTTP errors can also occur, so the script should check the status code first and then read the error code when one is present.